`audience` in an Anthropic federation rule for Google Cloud names the consumer that an identity token must have been issued for. Set it to precisely the value the workload passes when it asks the metadata server for a token. With this request, the rule's value is `https://api.anthropic.com`:

```text
GET http://metadata.google.internal/computeMetadata/v1/instance/service-accounts/default/identity?audience=https://api.anthropic.com&format=full
Metadata-Flavor: Google
```

Once `audience` is pinned, the rule rejects tokens issued for other consumers, so Workload Identity Federation (WIF) does not exchange them for Claude API access tokens under that rule.